**What should I type to get a clickable prototype from Claude Cowork?**

*Folder's ready with the spec and design system files. What prompt do I use?*

With Claude Cowork pointed at that working folder, paste this:

```
Build a clickable HTML prototype of the flow in this folder using only components from our design system library. Wire up the navigation, use realistic placeholder data, and write it to prototype/index.html so I can click through in a browser.
```

The prompt restricts Cowork to your library's components, asks for working navigation and realistic data, and names the output file. Open prototype/index.html in a browser to click through the flow. It works whether or not the Design plugin is installed.